Tomás keeps his notebooks in a folder three levels deep inside a research repository. He is wiring up an agent with the Claude Agent SDK for Python so that it can read the commit history, and he was about to pass the notebook's current folder as the repository location.

That shortcut is unreliable. The Git MCP server (`mcp_server_git`), which gives an agent Git tools over the Model Context Protocol, requires a valid Git repository path, and `os.getcwd()` may return a subdirectory. The Claude Cookbook observability agent example asks Git itself for the top-level folder:

```python
import shutil
import subprocess

git_executable = shutil.which("git")
if git_executable is None:
    raise RuntimeError("Git executable not found in PATH")
git_repo_root = subprocess.run(
    [git_executable, "rev-parse", "--show-toplevel"],
    capture_output=True,
    text=True,
    check=True,
).stdout.strip()
```

Tomás then passes `git_repo_root` after `--repository` in the server's `args` list.